**Unresolved server tool calls and the Claude API user reply**

A server tool is one that runs on the API side, while client tools run in the developer's code. An assistant turn can call both kinds and leave the server tool without a result block. In that case the user message must hold `tool_result` blocks and nothing more. Adding text after them ends the turn early. If Claude called the server tool directly, the request then fails with a 400 error that names the unresolved server tool.